A cleanup job at a podcast-hosting company loops over old file versions in its Amazon S3 buckets and removes them permanently. On the bucket that holds retained data from the company's Claude-based show-notes writer, every attempt under `slab/` is refused.

That bucket was built from the Enterprise Frontier Safeguards (EFS) CloudFormation template for a customer-held bucket, and the refusal comes from one bucket policy statement:

```yaml
- Sid: NobodyHardDeletesSlabVersions
  Effect: Deny
  Principal: "*"
  Action: s3:DeleteObjectVersion
  Resource:
    - Fn::Sub: "${RetentionBucket.Arn}/slab/*"
    - Fn::Sub: "${RetentionBucket.Arn}/safeguards-data/slab/*"
```

The principal is `"*"`, so the company's own job is blocked along with everyone else. Versions in those folders still go away, because the lifecycle rules remove them, and the job can skip both prefixes. Emptying the bucket requires removing this statement first. For a bucket in use, the template says not to edit the bucket policy after deploying.